**My host already gets a file list for each skill from `skills/get`. When would I ever need a directory read?**

Often you won't. In SEP-2640, the MCP Skills Extension (Final, created 2026-04-23), a skill entry that carries a `resources` manifest gives the host the complete list of the skill's files. A host acting on such a skill MAY answer "what is in `templates/`?" from the entry alone.

`resources/directory/read` is useful in three other situations:

- Dynamically generated skills, whose entry says `"resources": "dynamic"` and so has no manifest.
- Resource trees that are not skills at all.
- Getting the server's current view of a directory without refreshing the entry first.

All three require a server that declares `directoryRead: true`.